A puzzle magazine has one overloaded Claude agent that invents crossword themes, writes clues and checks difficulty. Nobody has pinned down what "finished" means, and the house clue-writing rules are pasted into every prompt.

Three Claude Managed Agents features map onto these problems. Outcome definitions state what success looks like, with evaluation hooks and success criteria configuration, so the editor's standard for a finished puzzle gets written down. Multi-agent orchestration splits the work, offering composition patterns, sub-agent invocation and result handoff; a theme agent could invoke a clue-writing sub-agent and receive its results. Skills have a packaging and loading model for managed agents, which makes a skill the place to put the house clue rules instead of repeating them in each prompt.